Halfway through a long answer, a data engineer named Samuel realizes that he asked the wrong question. He wants to cut the answer short, but two agents are still working in the background on a migration, and he worries that interrupting will end them too.

Samuel is in one of his own cloud sessions in Claude Code on the web. The Claude Code 2.1.359 release of January 5, 2027 changed what Stop does in a user's own cloud sessions: it ends only Claude's current reply. Background agents keep running.

He presses Stop, the reply ends, and the migration agents continue while he types the corrected question. The change also matters when he wants everything halted. Pressing Stop is not enough in that case, because the background agents are stopped separately, so he has to stop them as a step of its own.